**I'm new to prospecting and some of the lead-finder spreadsheet headings puzzle me. What goes under "Why now", "Contact route", "Signal source" and "Warm path"?**

The output template of the lead-finder skill in Anthropic's Small Business plugin defines each one for its XLSX prospect list. "Why now" holds the signal, meaning the triggering event, in one sentence with its date; the template's made-up example includes a building permit filed on Mar 14. "Contact route" holds an email address, a phone number, or the path to find one. "Signal source" records where the trigger came from, with a link where one exists. "Warm path" notes a shared customer or connection, if there is any.